**I learned that system content always goes first. Is that still true when repeating an instruction after a Claude compaction?**

Not here: the repeated instruction goes last. To restate an instruction, effort level or tool change after compaction in the Claude API (beta, `compact-2026-09-04`), order the next request's `messages` like this:

1. The compaction block.
2. Any kept turns, meaning turns that follow the block.
3. Your new `user` message.
4. The `role: "system"` message.

On preserved-thinking models such as `claude-haiku-5-5`, a system message placed before or between the kept turns invalidates every kept thinking block after it. For subsequent requests, don't move or edit those entries. Add each new turn after the system message.